A team lead at a logistics firm has months of pager history and postmortems but no written troubleshooting guides, and nobody has time to author them. Phase 1 of Anthropic's On-Call Kit (anthropics/oncall-kit), named Mine, drafts them from that record. Claude reads the last 30–90 days of resolved incidents across pager history, alert-channel threads and postmortems, and clusters them into failure classes. It writes one draft reference file per class under `skills/triage/references/*.md`, and seeds `lessons.md`, the running log of what incidents taught. It also proposes a routing tree in `ONCALL.md`, built from CODEOWNERS plus who actually responded in past incidents. At the gate, a human reviews every draft, and entries with low confidence stay marked as such, so the lead can see which claims rest on thin evidence.